**What cleanup does a Python Claude agent need if it quits while background tool calls are still going?**

With async tools on the Messages API, calls answered with `"status": "running"` still need a final result. Handle them in `finally`:

```python
try:
    run_loop()
finally:
    unsent = take_finished(0)
    for tool_use_id in running:
        content = f"{packages[tool_use_id]}: This tool call was stopped before it finished. Its outcome is unknown."
        unsent.append({"type": "tool_result", "tool_use_id": tool_use_id, "content": content, "status": "failed"})
    running.clear()
    packages.clear()
    stop.set()
    executor.shutdown(wait=False, cancel_futures=True)
    if unsent:
        add_results(unsent)
```

`take_finished(0)` is your helper collecting finished calls, `running` tracks unfinished ones, `packages` names their work, `stop` is a `threading.Event`, `executor` is the thread pool, and `add_results` writes to `messages`. Nothing is sent to the API here. The results matter if you save the conversation and send it again later.